A developer at one branch of a media group holds an Admin API key with the `read:plugins` scope. Curious how a sister branch versions its plugin, he puts that branch's ID into his request and gets a 404.

That is the defined behavior of List Plugin Versions (`GET /v1/organizations/plugins/{plugin_id}/versions`) in the Claude Plugins API. Reading a different organization through the `organization_id` query parameter is reserved for `read:org_audit` or `read:compliance_org_data` keys created for all of a parent organization's linked organizations. Any other key, his included, may pass only its own organization's ID, and naming another organization returns a 404. A separate rule covers keys with no organization of their own: these must always pass `organization_id`.

The Plugins API is available to Claude Enterprise organizations only, not to Claude Platform (Claude Console) organizations or organizations with HIPAA readiness enabled.